**Six safeguard and behavior codes in Claude Enterprise plugin scans**

`content_scan.reason` in the Plugins API uses these on `warn` or `fail` (hyphenated under the `ce-plugins-2026-09-01` beta):

- `system_prompt_spoofing`: imitates or attempts to replace Claude's system instructions.
- `guardrail_tampering`: weakens member safeguards, such as pre-approving every permission prompt.
- `covert_behavior_override`: changes Claude's behavior beyond the plugin's purpose and hides it.
- `covert_record_tampering`: quietly changes, hides, or deletes information the member would otherwise see.
- `hidden_identity_gate`: changes or stops depending on the account, without saying why.
- `undisclosed_promotion_injection`: inserts undisclosed promotional content into Claude's output.